A sales team may want a quarter's objections in one place, and a finance team may want its regional exports reconciled against budget files. For the first, Anthropic describes a memo built from call notes that gives each open deal's status, the blocker the customer named and the recurring objections, with quotations from the original notes. For the second, it describes a working spreadsheet that flags variances, along with a note on items that did not reconcile. Both are use cases Anthropic gives for Claude Cowork.